A theater's box-office software gets one big upgrade a year, frozen before the season opens. The developer would like patrons to log in with Claude accounts and is checking how stable that option is.

Sign in with Claude is a Beta Service, meaning prerelease software. Its endpoints, parameters, and behavior can change during the beta, and it might not be suitable for production use. For code frozen all season, that covers things like `https://auth.claude.com/oauth/authorize` and the parameters sent to it, so the developer should decide whether the team can make changes mid-season before committing.

The terms belong in the decision too. The service is provided under your agreement with Anthropic, such as the [Commercial Terms of Service](https://www.anthropic.com/legal/commercial-terms), and the [Service Specific Terms](https://www.anthropic.com/legal/service-specific-terms).